The `review-pr` command of the pr-review-toolkit plugin includes tips on when and how to use it. It advises running the review early, meaning before creating the PR and not after. High-priority issues should be fixed before lower-priority ones, and the review should be re-run after fixes to verify that the issues are resolved. When the concern is already known, the tips recommend targeting specific aspects, such as `tests` or `errors`.